Warm or referral outreach in the outreach-composer skill of Anthropic's Small Business plugin is a sequence of 3 messages over 2 weeks. On day 0, the first message leads with the connection by name and asks directly, with a ceiling (maximum length) of 150 words. On day +5, the second adds the specific relevance to the prospect's situation in up to 70 words. On day +14, the third closes out in up to 50 words and mentions that the sender will tell the referrer they tried.